`history.md` is the event log kept for each matter by the matter-workspace skill in Anthropic's ai-governance-legal plugin (claude-for-legal repository). The log is append-only, with the most recent entry at the top. Its seed holds one dated entry, which notes that intake is complete, gives the slug and active status, and leaves room for initial context worth preserving beyond matter.md, the matter's summary file:

```markdown
## [YYYY-MM-DD] — Matter opened

Intake completed. Slug: `[slug]`. Status: active.
[Any initial context worth preserving beyond matter.md — e.g., "Opened in response to inbound MSA draft from [counterparty]."]
```